Asking for more progress updates takes up to two steps on the Messages API, where showing these notes between tool calls is in beta. First, the system prompt names the moments when a supported model such as Claude Opus 5.5 should write one, for example before the first tool call and at the end. In Python:

```python
system="Before each tool call, say what you found and what comes next.",
```

Second, if a turn stays quiet anyway, the app counts the silent tool-calling steps and sends a turn-scoped system message requesting an update.